**Q: My understanding is that data given to an agent built with launch-your-agent is stored as session data, so the skill is fine with made-up inputs for a first version. Correct?**

Yes, on both points. When a founder names a sensitive input during the interview, the launch-your-agent skill tells Claude to remind them that the Claude Managed Agents sandbox and Anthropic store session data, and that there is no ZDR (zero data retention). The skill also says that synthesized data is fine for v0, the first version of the agent, so that version can run on made-up inputs in place of the sensitive material. The reminder belongs to Q3 of the interview, "Inputs", where each thing the agent needs to read is sorted into a Claude Managed Agents primitive.